A freelance media buyer named Tobias has inherited a client's Reddit advertising. The conversion numbers look odd, the targeting was chosen by someone who has left, and new ad copy is due. He asks whether one tool for Claude covers all of these jobs.

According to its listing in the Claude marketplace, the Reddit Ads Optimizer – Automations.app plugin covers four kinds of work. It audits Reddit Ads. It reviews community and keyword targeting. It drafts transparent Reddit ad creative. It also diagnoses Reddit Pixel, Conversions API, attribution, CPA and budget pacing.

Tobias's problems map onto that list: the odd numbers fall under the diagnosis of Reddit Pixel, Conversions API and attribution, the inherited targeting under the review, and the copy under creative drafting. The listing says all of this is done with nine read-only skills, so the work is auditing, reviewing, drafting and diagnosing.